**Q: I saw something called Synthesize Bio in the Claude marketplace. What is it?**

Synthesize Bio is a plugin listed in the Claude marketplace. It lets Claude generate gene expression data from what the listing calls a "virtual human", and it lets Claude analyze that data as well. The input is a natural language prompt: you describe an experiment in ordinary words, and the platform produces the expression profiles with its Gene Expression Model, abbreviated GEM. The tagline on the listing is "Generate gene expression from a virtual human". To read more about virtual humans and GEM, or to register for an account, the listing directs people to https://www.synthesize.bio/.